Priya runs support tooling for a furniture retailer and is working through Anthropic's agent-sdk-workshop repository in Python. She wants her agent to look up delivery dates, and none of the tools she has tried can do it. She wonders where new abilities are supposed to go.

They belong in the workshop's shared tool library, the file `02-breakouts/_shared/tool_library.py`. It already holds 19 tools, and a capability missing from those 19 is added by writing a new tool in that same file. Priya opens it, finds a category that fits or starts a new block, and writes an Agent SDK `@tool` function there.

Two existing tools show the range of effort. `list_memories` is the simplest, at two lines of logic, and `query_metrics` is the most complex, at about 30 lines with mock data generation. Her delivery lookup will land somewhere between them.